**How a nomination becomes a role in MCP**

To gain a new role in the Model Context Protocol (MCP) project, a nominee or their sponsor first files an issue at github.com/modelcontextprotocol/modelcontextprotocol, the specification repository. That issue uses the nomination template and links to qualifying contributions. Sponsors then state their support in the same thread, and the community has 7 days to comment. The body that approves the role makes its decision and writes the result in the thread. Last, access is granted through github.com/modelcontextprotocol/access and the person completes onboarding. These five steps are the contributor ladder's advancement process.